**Where do I see what Claude changed in a cloud session?**

*First time using Claude Code at claude.ai/code. It says it finished, but I can't tell how much code it touched or how to look at it.*

Look at the panel beside the chat. Once Claude has pushed its changes to a branch, a card labeled **Changes** appears there with a count of lines added and lines removed, for example `+42 -18`. Those numbers cover the whole session. The counts are clickable: click them and the diff view opens, where you can read the edits line by line. The card reports changes after the push, so check it once Claude has pushed its branch to GitHub.